A connect token has leaked, and the certificate authority (CA) of your Claude Enterprise MCP tunnel is already revoked. In that situation the new connect token is deployed before anything else. Next comes the normal CA replacement that matches what you supplied at deployment, minus the part that revokes the old CA. Cleanup isn't skipped along with it: if a setup token was involved, an Owner must still revoke it, and a Helm install must still have its `tunnel-setup` Secret deleted. These are the adjustments for replacing a revoked CA.